Chats and tasks began sharing one list and one composer by default in third-party (3P) Claude Desktop deployments on 2026-08-06. Users of v1.26832.0 pressed "New" to begin either kind of work, and found both kinds under Home in the sidebar, next to Code. This layout is the merged Chat and Cowork home.